**Sending a null multiagent block from PHP or Go**

An agent in the Claude Managed Agents beta loses its entire multiagent configuration when an update carries an explicit null for the `multiagent` field. PHP and Go developers each have a specific form for that null. From the PHP SDK, it travels as an extra body parameter in the request options: `requestOptions: ['extraBodyParams' => ['multiagent' => null]]`. From the Go SDK, the `Multiagent` field receives a typed null struct: `Multiagent: param.NullStruct[anthropic.BetaManagedAgentsMultiagentParamsUnion]()`.